**A mismatch between prose and code in "Tool search with embeddings"**

Someone who reads that Claude begins with a single search tool would expect the request to list one tool. The prose of the November 24, 2025 Claude Cookbook recipe "Tool search with embeddings" makes exactly that statement about `tool_search`, yet its Python conversation loop includes all of the library's tools alongside the search tool each time it calls Claude. The difference sits in one argument to `messages.create`, where the full list `TOOL_LIBRARY` is concatenated with the search tool's definition:

```python
response = claude_client.messages.create(
    model=MODEL,
    max_tokens=1024,
    tools=TOOL_LIBRARY + [TOOL_SEARCH_DEFINITION],
    messages=messages,
    extra_headers={"anthropic-beta": "advanced-tool-use-2025-11-20"},
)
```